Two limits exist for browser traffic to the Claude API: the `anthropic-dangerous-direct-browser-access: true` header must be present, and certain organization and workspace settings block such requests even with it. An ordinary server-side HTTP client normally meets neither limit, because it leaves out the header that triggers them. Browsers add that header, which is named `Origin`.